# CONTRIBUTING: setting up this repository's Claude experiments

This project calls the Claude API from Python. Contributors here already have a Go toolchain, so these notes build `ant`, the Claude Platform CLI, from source.

## Build the CLI

The source install requires Go 1.26.11 or later.

```bash
go install github.com/anthropics/anthropic-cli/v2/cmd/ant@latest
```

The binary lands in `$(go env GOPATH)/bin`. When that folder is missing from your `PATH`, append it:

```bash
export PATH="$PATH:$(go env GOPATH)/bin"
```

## Sign in on your own machine

```bash
ant auth login
```

Finish in the browser window that appears. A first-time sign-in asks for a workspace, and before that for an organization if your account is in more than one. The Python SDK then finds these credentials without extra configuration. One exception applies: if `ANTHROPIC_API_KEY` is set in your shell, the automatic use of your sign-in does not happen.

## Create a scratch project

Keep experiments in their own folder and virtual environment, then add the Anthropic Python SDK, whose package name is `anthropic`:

```bash
mkdir claude-quickstart && cd claude-quickstart
python3 -m venv .venv && source .venv/bin/activate
pip install anthropic
```

## Why laptops and pipelines differ

We use the CLI sign-in because it is the recommended method for local development. An API key is also a valid local option. Jobs in CI follow a different rule: code running there, or on a server with an identity provider, should be set up with Workload Identity Federation instead of a CLI sign-in.